Before approving a prototype, the support lead at a ticketed-events company asks her developer why the bot decided to cancel an order. The developer has logged only the function name.

Printing the full response content from the Claude API gives more to inspect. The Claude Cookbook customer service agent recipe (Python, published April 3, 2024, with `claude-opus-5-5` as the model name in its code) does so after every call:

```python
print(f"Stop Reason: {response.stop_reason}")
print(f"Content: {response.content}")
```

In the recipe's sample output for "Please cancel order O1 for me.", a text block came before the `tool_use` block, the part that requests a tool call. That text held Claude's reasoning inside `<thinking>` tags. It named `cancel_order` as the relevant tool, noted that the function requires an `order_id` parameter, and confirmed that the user had provided "O1". This describes one recorded run from that recipe.